**Import, export and generation in the Canva connector for Claude, compared**

Among the 17 tools in the Canva connector for Claude, three groups share a naming pattern. Each has a tool named for an action on a Canva design and a second tool, beginning with `get-`, whose name ends in "status" or "job". The groups are import, export and generation.

| Group | Action tool | Companion tool | Additional tool | Total |
|---|---|---|---|---|
| Import | `import-design-from-url` | `get-design-import-from-url-status` | none | 2 |
| Export | `export-design` | `get-design-export-status` | `get-export-formats` | 3 |
| Generation | `generate-design` | `get-design-generation-job` | none | 2 |

Import brings a design in from a URL, and the source of the design is written into both tool names. The companion tool, `get-design-import-from-url-status`, is for checking how the import stands.

Export is the largest of the three groups. It is the only one with a third member, `get-export-formats`, alongside `export-design` and `get-design-export-status`.

Generation differs in its wording. `generate-design` produces new Canva designs, and its companion uses the word "job" where the import and export companions use "status". The exact name is `get-design-generation-job`.

Seven tools belong to these three groups. The other ten of the connector's 17 tools have names that cover finding and reading designs, organizing folders and commenting.